Every morning at five, a fish wholesaler wants an agent to compile a price sheet, and its operations lead also wants the Claude rate limits readable from Terraform. The company could use either Claude Platform on AWS or Claude Models on Google Cloud (Anthropic managed), so the developer compares what the Anthropic Terraform provider offers on each. Three types appear only in the Google Cloud list:

* `anthropic_beta_deployment`, the beta resource for scheduled deployments of an agent
* the `anthropic_rate_limits` data source
* the `anthropic_workspace_rate_limits` data source

The list for Claude Platform on AWS has none of them. Every other usable type, such as `anthropic_beta_agent` or `anthropic_skill`, is the same on both platforms. Since the wholesaler wants both the schedule and the limits in Terraform, Google Cloud is the platform whose list covers the whole plan.